**Our machine image already has the repo cloned. Do I have to write a checkout hook for the Claude Code self-hosted runner to use that copy?**

No. From Claude Code v2.1.328, `--repository-folder <owner>/<repo>=<folder>` tells a runner at `--capacity 1` to use `<folder>` as the clone of a repository that no `checkout` hook prepares. That is how you reuse a pre-warmed checkout.

```bash
claude self-hosted-runner --capacity 1 --repository-folder acme/web=<folder>
```

Replace `<folder>` with the location of your clone. Repeat the flag for each additional repository, or put comma-separated entries in `SELF_HOSTED_RUNNER_REPOSITORY_FOLDER`. The setting is unset by default. The runner is the process that executes Claude Code cloud sessions on your own hosts, part of self-hosted environments, which are in public beta on Team and Enterprise plans.